**Q: What does this mean? It appeared when I moved from Claude Sonnet 5 to Claude Opus 5.6, and my tool definitions are unchanged.**

```text
tool_choice: type "tool" and "any" are not supported for this model.
```

The request tries to force a tool call, which Claude Opus 5.6 doesn't allow. That text comes with a 400 error whenever `tool_choice` has type `tool` or `any`, including on the token counting endpoint. It is a breaking change for Messages API code written for Claude Sonnet 5 or for Claude Opus 5, 4.8, 4.7, 4.6, 4.5, or 4.1.

Change `tool_choice` to type `auto`, use strict tool use or structured outputs, and say in the prompt when the tool applies. Also handle responses that contain no `tool_use` block, because Claude Opus 5.6 might not call the tool.